**Sharing entity filing data outside the tracker**

Finance teams, legal ops staff and outside registered agents can receive entity filing data as a flat export from Anthropic's claude-for-legal entity-compliance skill. There are two shapes to choose from. Without a format option, the result is a CSV. For a report or Slack message, a markdown table is available instead, covering only filings in the coming 90 days. In the corporate-legal plugin the table version is requested like this:

```
/corporate-legal:entity-compliance --export --format table
```